**Getting schema-matching JSON back from an agent**

An application that parses an agent's answer in code needs that answer in a known shape. Release 0.1.45 of the TypeScript Claude Agent SDK, which also brought Microsoft Foundry support, let an agent hand back JSON validated against the developer's own schema. The name of this capability is structured outputs.